`revenue-accelerator.md` is a reference file in the rest-api skill of the Zoom plugin, a partner-built Claude plugin kept in the anthropics/knowledge-work-plugins GitHub repository. Its path is `partner-built/zoom-plugin/skills/rest-api/references/revenue-accelerator.md`. The file describes itself as the "authoritative endpoint inventory for Revenue Accelerator": it lists the methods, paths, summaries and operation IDs of the Zoom Revenue Accelerator API, and it mirrors the official Zoom API Hub OpenAPI document for that product area.